Lena generates Claude Code configuration on the fly for each test run. To avoid writing temporary files, she streams it through a named pipe and gives `claude` the pipe's path. Claude Code rejects it at startup.

The `--settings` flag of Claude Code needs a regular file. A device, a FIFO (named pipe), or a socket produces this message, followed by the path:

```text
Error: Cannot use settings file (Not a regular file (device, FIFO, or socket))
```

Had she passed a directory, Claude Code would have rejected that too, reporting an `EISDIR` reason. Lena changes her script so that it writes the generated configuration to an ordinary JSON settings file, keeps that file under the 2 MiB limit, and passes its path to `--settings`.